**Naming an advisor by family or by exact version in Claude Code**

To follow Claude Code's current default version of a model family as advisor, write `"fable"`, `"opus"` or `"sonnet"`; to name one version, write a full ID like `"claude-opus-5-5"`. Two limits apply: a model less capable than the main model doesn't qualify, and choosing `"fable"` needs Fable access. The string goes in the `advisorModel` key, which `~/.claude/settings.json`, `.claude/settings.json`, `.claude/settings.local.json` and managed settings all accept.

```json
{
  "advisorModel": "claude-opus-5-5"
}
```

This key selects who answers the server-side advisor tool, a deprecated feature that starts turning off in January 2027.